**Seeing Request access at claude.ai/science**

A Team or Enterprise member may find **Request access** at claude.ai/science when the organization's Claude Science **Remote Control** setting is off. Requests land on the **Requests** tab of **Organization settings**, where Owners review them. Before turning the setting on, an Owner should know its reach: members can then attach servers or clusters by remote control, and if **Members' computers** is also on, run code directly on their own machines where supported, which protects their files less. The same switch carries over to Claude Code.